**Q: I administer Claude for our organization. How long are employees' incognito conversations kept?**

On Team and Enterprise plans, incognito chats are retained for 30 days for safety. They are kept longer when your organization's data retention policy calls for it, and a custom data retention setting is available for Enterprise plans. Employees won't see these conversations in their chat history, because an incognito chat is a temporary conversation that isn't saved there or to Claude's memory, but the retention period applies regardless. On both plans, incognito chats are also part of the organizational data exports available to account Owners.